**Automatic caching first, explicit breakpoints second**

Prompt caching on the Claude API is the lever for a system prompt and tool definitions that get billed again on each call. Adoption has an order. Automatic caching comes first. An explicit breakpoint, a marker placed on the static prefix, is added in two situations: many independent conversations share that prefix, or the layers of the prefix change at different rates. One placement rule applies throughout: dynamic content located above the breakpoint defeats the cache, so it belongs in the user turn.